**Q: My helical de novo binders are all acidic, and the antibody fragments I've handled were basic. I suspect that's normal for this kind of design. Am I right?**

Yes, that matches the binder-gauntlet back-tests in Anthropic's `anthropics/life-sciences` repository. Nine of the ten antibody-derived reference proteins had a basic computed isoelectric point (pI 7.9–9.2); brolucizumab, at 4.9, was the exception. Anakinra, ecallantide, desirudin and every de novo or scaffold reference were acidic, with pI from 4.04 to 6.75. The back-tests page says a helical de novo panel will usually sit with that acidic group, so an acidic pI alone places a design among familiar company.